# Claude Desktop on Windows and macOS

Claude Desktop is Anthropic's desktop app for Claude. It can be deployed on two platforms, Windows and macOS, and the Claude Help Center treats these as separate jobs. One guide, "Deploy Claude Desktop for Windows," covers Windows machines, and another, "Deploy Claude Desktop for macOS," covers Macs. An administrator who is responsible for only one operating system needs only the matching guide, while someone who manages both kinds of computer has two guides to follow.

Deployment, meaning getting the app onto the machines where it will run, is one of two topics that matter to an organization. The other is enterprise configuration, which Claude Desktop also supports. The Help Center covers enterprise configuration in its own article, apart from the two platform guides, so a question about configuring the app for an organization has a different starting point than a question about deploying it.

The operating system also matters at the level of features. Claude Desktop on Mac has a feature named quick entry, and its Help Center article is titled "Use quick entry with Claude Desktop on Mac." Because that guidance is written for the Mac, a person who describes quick entry to a colleague should name the platform along with the feature.

| Topic | Platform named in the Help Center article |
|---|---|
| Deployment | Windows and macOS, one guide each |
| Enterprise configuration | No platform in the title |
| Quick entry | Mac |